**Claude Java SDK structured outputs: where do the keys of nested objects come from, the class name or the field name?**

The field name. When a class has fields typed as other classes (composition), the schema that the Claude Java SDK derives for structured outputs turns each such field into a sub-object keyed by the field's name.

```java
static class A {
    public String a;
}

static class B {
    public String b;
}

static class Composed {
    public A composedA;
    public B composedB;
}
```

Deriving the schema from `Composed` yields nested output:

```json
{
  "composedA": { "a": "hello" },
  "composedB": { "b": "world" }
}
```

The keys are `composedA` and `composedB`, while the class names `A` and `B` don't appear as keys. Composition is the pattern for nested JSON. Inheritance has the opposite effect and produces a flat object.